The Attentive MCP server, listed in the Claude marketplace as the Attentive plugin, supports people who manage more than one Attentive account. Such a user can switch between accounts while working through Claude or another AI assistant. Switching covers the Attentive accounts that the user has access to, and the channels and features on offer depend on the account and its enabled capabilities.